# Decision guide: which tool denials will `SDKPermissionDeniedMessage` report?

In the TypeScript Agent SDK, `SDKPermissionDeniedMessage` (`type: "system"`, `subtype: "permission_denied"`) arrives when the permission system denies a tool call without an interactive prompt. A UI can use it to show the denial immediately, instead of only seeing the `is_error` tool result that comes afterwards. Its coverage depends on how the run handles permission prompts.

| Your configuration | What happens to calls that would prompt | What the event reports |
| - | - | - |
| `canUseTool` callback with the default `permissionPrompts: 'host'` | They go to your callback | Denials Claude Code decides by itself without calling the callback |
| Neither `canUseTool` nor `permissionPromptToolName`, or a bare `-p` run | Denied, unless a `PermissionRequest` hook allows them | Those denials, plus the ones Claude Code decides by itself |
| MCP prompt tool set in `permissionPromptToolName` | An MCP prompt tool is configured for them | By default, no denied tool calls |
| `permissionPrompts: 'none'` | Denied, even when `canUseTool` or an MCP prompt tool is also set | Those denials, plus the ones Claude Code decides by itself |

Two version limits apply. Claude Code before v2.1.223 didn't emit the event in runs without a callback, and the `permissionPrompts: 'none'` behavior requires Claude Code v2.1.259 or later.

One exclusion holds in all four rows: denials decided on the `PreToolUse` hook path are skipped. That covers a hook that denied the call itself, and also a deny rule that overrode the hook's allow or ask decision.

If you need a complete count, read `permission_denials` on the result message, which is the authoritative record. The event is best-effort, and Claude Code occasionally records a denial without emitting it.